Consider a Java batch of summarization requests that all cite one PDF in the Claude Files API, where the job turns out to need three hours but the file was uploaded with a two-hour lifetime. Messages sent after the second hour fail, because they reference an expired file, and the lifetime cannot be adjusted once the upload is done. The value responsible is `expiresInSeconds` on the Anthropic Java SDK's `FileUploadParams` builder, so it should cover the whole period of use from the start. Expiry is not a guaranteed-deletion control.